**Q: I have a witness deposition coming up and someone mentioned Anthropic has a Claude plugin for litigators. Is there something in it that builds the outline?**

Yes. The litigation-legal plugin, in Anthropic's GitHub repository anthropics/claude-for-legal, includes a skill called deposition-prep. You invoke it with the witness's name as the argument:

```
/deposition-prep [witness name]
```

The skill builds a deposition outline for that witness. It pulls the witness's documents from the eDiscovery platform, organizes topics around the case theory, and surfaces impeachment material, meaning material for confronting the witness and challenging their testimony. It is also meant to be used when you phrase the request in plain words, such as "depo prep for [witness]", "build a depo outline" or "prepare for [name]'s deposition".